A developer who wants a security check on demand, before making a commit and without leaving the terminal, can have Claude search the codebase for potential vulnerabilities. Any issues that turn up come with detailed explanations. This ad-hoc analysis is started by running one command in Claude Code, which Anthropic added on August 6, 2025:

```
/security-review
```